**Zoom Chatbot API: auth model and send endpoint**

The Zoom Chatbot API is the bot-level option for Zoom Team Chat integrations. The team-chat skill of the partner-built Zoom plugin, found in Anthropic's knowledge-work-plugins repository, says to use client credentials with it when messages or actions should appear as a bot. Its typical endpoint for sending a bot message is:

```
POST /v2/im/chat/messages
```